**Keeping thinking and compaction blocks intact across beta turns in C#**

When a multi-turn C# program uses the beta Messages endpoint of the Claude API, the assistant's reply goes back into the history, and any thinking or compaction blocks in it should arrive unchanged. The Anthropic C# SDK achieves this by carrying each block over as JSON. Read `Json` from every response block, pass it to the `BetaContentBlockParam` constructor, and set the resulting list as the `Content` of a `BetaAssistantMessageParam`.

```csharp
using System.Linq;
using Anthropic.Models.Beta.Messages;

BetaMessage resp = await client.Beta.Messages.Create(betaParams);
messages.Add(new BetaAssistantMessageParam
{
    Content = resp.Content.Select(b => new BetaContentBlockParam(b.Json)).ToList()
});
```